Step 1 of the `procedure-coding` skill, from Anthropic's anthropics/healthcare repository, is titled "Abstract every billable service from the note". It tells Claude to read the encounter documentation and list each distinct billable service performed at that encounter. Claude works by category, and there are six: evaluation and management, ancillary services that ride alongside the visit, procedures and surgery, laboratory and pathology, imaging, and medicine services.